**One user asked Claude Opus 4.8 for a capital city and got a line. Another asked about pricing strategy and got pages. Same system prompt. Why?**

Claude Opus 4.8 doesn't default to one fixed level of verbosity. It estimates how complex the task is and sizes the response to match. A simple lookup, like the capital city, usually gets a shorter answer, while open-ended analysis, like the strategy question, usually gets a much longer one.

If that variation suits your product, nothing needs to change. If your product depends on a certain output style or length, you might have to tune your prompts so that Claude Opus 4.8 knows the verbosity you expect.